**Reading back a Claude Tag network rule after an update**

After a successful edit of a Bundle Domain (a network rule of a Claude Tag Bundle), the Claude API replies with the rule itself. In a sample 200 body, `id` and `bundle_id` identify the rule and its Bundle, `action` shows allow or block, and `match` nests `condition`, `hosts`, `methods`, `path_patterns`, and `ports`. The body also carries `read_only`, the timestamps `created_at` and `updated_at`, and `"type": "bundle_domain"`. This return value of the beta Update Bundle Domain endpoint is a `BetaClaudeTagBundleDomain` object.